Hostinger Reach is an AI marketing assistant that designs and writes polished, mobile-ready emails. Anthropic's case study of Hostinger gives it as an example of the new features that the Hostinger team explores with each advancement in Claude's capabilities. The web services company views its partnership with Anthropic as central to its long-term mission of simplifying technology and empowering creators.